A partner launching a small private equity fund has no house format for the papers that go to the approval committee and wants to know what a standard one contains, and in what order. The ic-memo skill in Anthropic's `anthropics/financial-services` GitHub repository gives a standard investment committee memo format of nine sections:

I. Executive Summary
II. Company Overview
III. Industry & Market
IV. Financial Analysis
V. Investment Thesis
VI. Deal Terms & Structure
VII. Returns Analysis
VIII. Risk Factors
IX. Recommendation

The skill applies this outline in Step 2 of its workflow, after the inputs have been gathered. Because the partner has no template to provide, this is the structure the skill lays out for Claude; the skill says to use a firm's standard template when the user supplies one.